Can a request compel Claude Sonnet 5.6 to invoke a tool? Trying to do so can end in a 400 error from `claude-sonnet-5-6`. Take a ticket router whose requests demand that the model call a classification tool on each message: once that router is pointed at Claude Sonnet 5.6, its calls may be rejected. The setting responsible is forced tool use. Anthropic mentions it in the same list as prefill and sampling parameters, all three being examples of request settings that can bring back a 400 on this model.